When an analysis in Claude calls for a public company's SEC filings, its financial statements or its operational key performance indicators (KPIs), one integration covers all three types of data. Its coverage extends to 3,500+ public companies. This is Daloopa, a data provider that Claude for Financial Services reaches through a Connector, the term for a direct integration between Claude and a provider.